"Whatever is newest" and "exactly this version" are the two ways a Claude Managed Agents (beta) session can select its agent, the persisted and versioned configuration it runs on. To get the newest, pass the bare ID, such as `"agent_abc123"`. To choose a particular version, pass `{type: "agent", id, version}`. Either value goes in the same place, the `agent` field of `POST /v1/sessions`.